An IT administrator keeps an inventory of every integration his colleagues add to Claude, recording how many operations each one offers and how they are grouped. The next row is for IDC Quanta, the connector that links Claude to IDC's research library. Its Claude marketplace listing shows 24 tools, a tool being a named operation that the connector exposes to Claude. The names fall under four prefixes. One tool begins with `document-download`, namely `document-download_search_download_document`. Seven begin with `qda`, such as `qda_qda_list_datasets`. Four begin with `search`, such as `search_search_documents`. The remaining twelve begin with `techleader`, such as `techleader_list_vendors`. He enters the total of 24 with that breakdown, and adds the listing's statement that IDC Quanta does not create, edit or delete anything in a user's account.